Rukmini runs support operations at a furniture retailer. Her team uses an AI agent, and every morning someone pastes the same long note into it: how refunds are triaged, which steps come first, what tone to use. She wants that know-how to become something the agent simply has, in a form that isn't a private trick of one person.

Agent Skills fit this need. Agent Skills are a lightweight, open format for extending what an AI agent can do with specialized knowledge and workflows, and they give agents new capabilities and expertise in a standardized way. Rukmini writes the refund procedure once as a skill: a folder holding a `SKILL.md` file with a `name`, a `description` and the instructions. An agent that supports the format loads the skill on demand, and the morning paste can stop.